**Terraform keeps acting with some old credential, and there's no warning at all. Where should I look? (Anthropic provider, Claude API.)**

Check your environment for `ANTHROPIC_API_KEY` or `ANTHROPIC_AUTH_TOKEN`. When either one is exported, the Anthropic Terraform provider (beta) picks it ahead of every profile and says nothing about it, so a leftover key can override a fresh `ant auth login`.

Naming a profile in the provider block removes that override:

```hcl
provider "anthropic" {
  organization_id = var.organization_id
  profile         = "default"
}
```

With `profile` set, an exported key or token no longer beats it. Replace `default` with the name of the profile you want. This applies to the Claude API; on Claude Platform on AWS and Claude Models on Google Cloud, `profile` is refused and the cloud's credentials are used.